**Walkthrough: adding a `basic` credential in Python, argument by argument**

A team wants Claude to reach two areas of an inventory service with a username and password. The Python SDK call below adds the credential to a Bundle through the Claude Tag API (beta, Claude Enterprise organizations only).

```python
from pathlib import Path

import anthropic

client = anthropic.Anthropic()

credential = client.beta.organization.claude_tag.bundles.credentials.create(
    "capp_011CZkZjLP1cWxj5EtMmdgbq",
    display_name="Inventory service",
    allowed_hosts=["inventory.example.com"],
    path_prefixes=["/v1/stock/", "/v1/orders/"],
    auth={
        "type": "basic",
        "username": "inventory-bot",
        "password": Path("password.txt").read_text().strip(),
    },
)

print(credential.id)
```

**`display_name`.** "Inventory service" has 17 characters, far below the maximum of 255. This limit counts characters. The length limits on the path prefixes, username and password in the call count bytes, so text in which one character takes several bytes reaches them sooner.

**`allowed_hosts`.** One host is the minimum. The list could grow to 100 entries, but it can't be empty.

**`path_prefixes`.** The call uses two of the 8 entries allowed, which leaves six. Each prefix has 128 bytes at most. Omitting the argument would apply the credential to every path on the host.

**`username`.** The allowed size is 1 to 512 bytes. If the team loaded this value from configuration and got an empty string, the request would fail.

**`password`.** The file's contents can run to 8,192 bytes.

Should any argument fall outside its limit, the API responds with `400` and no error code, and it doesn't store the credential.